**The JWT hasn't expired, so why would Anthropic need a new one?**

*I've always treated identity tokens as good until expiry. Our GitHub Actions workflow runs two separate SDK scripts against the Admin API from the same token file.*

Expiry isn't the only limit. By default, Anthropic's workload identity federation accepts a JWT that carries a `jti` claim just once, and GitHub Actions tokens have that claim. After the first script exchanges the JWT, the second script can't use the same one.

Write a fresh JWT to the path in `ANTHROPIC_IDENTITY_TOKEN_FILE` before each new process starts. The same applies before each refresh, since the SDK or `ant` CLI refreshes the access token automatically ahead of its expiry. Two scripts mean at least two JWTs.